Marek administers his university lab's Claude API organization and keeps an Admin API key in his cleanup script. He plans to use that key to retire an identity provider the lab no longer trusts. It won't work for this job. The Claude API's beta Archive Federation Issuer endpoint (`POST /v1/organizations/federation_issuers/{federation_issuer_id}/archive`), which archives a registered external OIDC identity provider, does not accept Admin API keys. It requires an OAuth access token carrying the `org:admin` scope.

There are two ways to obtain one. Marek can log in from the command line:

```bash
ant auth login --scope org:admin
```

Alternatively, the token can come from a workload identity federation (WIF) rule. Either way, he sends the OAuth access token as the bearer value in the request's `Authorization` header.